**Worked example: an Organization Owner adds the single-cell-rna-qc skill in Claude.ai**

Priya is the Organization Owner for a genomics group that uses Claude.ai on a Team plan. The procedure that she follows is the same on an Enterprise plan. Her researchers want to judge the quality of their single-cell RNA-seq data quickly, spot and remove low-quality cells, and get standard quality control (QC) visualizations without coding it all from scratch. The single-cell-rna-qc skill gives Claude those abilities, so she decides to add it for the organization.

She begins by downloading the skill's ZIP file.

Next come the settings. Priya opens Organization settings, types "Skills" into the search, and clicks the first result. She looks at the switch for skills and the switch for code execution and makes sure that each one is on.

With both switches confirmed, she opens her organization's skills and plugins. At the top is an add button. She selects it and uploads the skill zip file.

The role of an admin also shows up from the user's side. Suppose that Tomas, a researcher in the group, had tried to add the skill himself and seen neither skills nor Add in Claude. An individual user in that position searches Settings for "Code execution" and makes sure that it is on. Because Tomas is on a Team plan, his step is to contact his team admin, and the same holds for someone on an Enterprise plan.